**Annotated walkthrough: a workflow that answers `@claude`**

The Claude Code GitHub Action runs Claude inside GitHub Actions. Setup begins in Claude Code with the `/install-github-app` command, which needs repo admin. It guides you through installing the GitHub app and setting the Anthropic API key secret on the repo. After that, save this file as `.github/workflows/claude.yaml`:

```yaml
name: Claude Code
on:
  issue_comment:
    types: [created]
  pull_request_review_comment:
    types: [created]
jobs:
  claude:
    if: contains(github.event.comment.body, '@claude')
    runs-on: ubuntu-latest
    permissions:
      contents: write
      pull-requests: write
      issues: write
      id-token: write
      actions: read
    steps:
      - uses: actions/checkout@v6
        with:
          fetch-depth: 1
      - uses: anthropics/claude-code-action@v1
        with:
          anthropic_api_key: ${{ secrets.ANTHROPIC_API_KEY }}
          claude_args: "--max-turns 5 --model claude-sonnet-5"
```

The `on` block fires on newly created issue comments and pull request review comments, and the `if` line limits the job to comments containing `@claude`.

Two inputs are absent on purpose. Without a `prompt`, the action waits for its `trigger_phrase`, the text it listens for in comments, which defaults to `@claude`. Supplying a `prompt` would instead make Claude run on the event with no mention needed. Without a `github_token`, the action authenticates as the Claude GitHub app installed during setup. That input is optional, and a token is passed only to override the app identity. The `id-token: write` permission is what allows the sign-in as the app, so it stays in the list.

To use the workflow, someone comments on a pull request, for example `@claude implement the spec in the linked Linear issue`. The action picks the request up, and Claude pushes commits and posts comments describing what it did.